"Open Source" was one of the key changes in Anthropic's Consumer Terms of Service update effective April 15, 2024. It had two parts. First, Anthropic clarified that its software may include open source software. Second, the updated terms described how open source license terms interact with the Consumer Terms of Service. The description itself is in the full updated terms.